`ncr-writeup`, the nonconformance report (NCR) skill in Anthropic's Claude for Manufacturing plugin, is built around four questions taken in order, because each depends on the one before it. First, what was found: the observed condition, measured where possible. Second, against which requirement: cited to a document and a locator. Third, how many parts: rarely just the one somebody found. Fourth, where they physically are, which the skill identifies as containment.